Take a request where `claude-fable-5-2` starts streaming, declines partway, and `claude-opus-4-8` completes the answer. The mid-stream decline is still charged at normal rates. The part handled by `claude-opus-4-8` is priced at that model's rates, and the developer does nothing to reprice the cache because the Claude API handles that automatically. These rules apply to server-side refusal fallbacks, the beta feature that a request opts into with the `fallbacks` parameter.